An OAuth-enabled Model Context Protocol (MCP) server entry in a Claude Code plugin needs only a type and a URL. The plugin-dev toolkit's mcp-integration authentication reference shows this configuration, in which the URL is a placeholder:

```json
{
  "service": {
    "type": "sse",
    "url": "https://mcp.example.com/sse"
  }
}
```

No additional authentication settings are required, because Claude Code carries out the OAuth flow itself.